**Configuration review: two overlapping policies for Claude Desktop 3P**

An administrator proposed two permission policies (per-group settings) in the Enterprise Admin Console. **Platform** ranks first and **Interns** second, and some people belong to both groups. Neither policy sets any connection setting. Both set **Plugin marketplaces** with **Also include the organization’s marketplaces** selected, so these people get marketplaces from both.

**Finding 1: the model restriction may not hold.** Platform narrows the model list, and Interns turns off one model in **Disabled models**. With no policy-owned connection, each model setting comes from the highest-ranked policy that sets it, or else from the organization-wide settings. The model list and **Disabled models** count as one setting, so Platform decides, and people in both groups can get the model that Interns turns off. An entry in the organization-wide **Disabled models** list would apply in every case. If their connection ever came from a policy with its own connection, all model settings would come from that policy.

**Finding 2: the tool block is ineffective.** Both policies set **Organization plugin settings**, the tool permissions, for the wiki server, and Interns blocks one tool. With marketplaces from several policies, permissions in all of a user's policies apply, but only the highest-ranked policy's permissions count for a server that several policies cover. Move the block into Platform.

**Finding 3: the organization-wide permissions have a narrow role.** In this combined case, they also apply if a policy supplying marketplaces leaves **Organization plugin settings** unset, and then only to servers that no policy of the user covers.

**Finding 4: the telemetry parts won't merge.** Each policy sets a different part of the OpenTelemetry settings. Only Platform applies, and the parts it leaves unset keep the organization-wide value. The token limit, banner, Auto mode rules, and Claude.ai data import settings each behave the same way.